Steps 2 to 4 of the authorization validation flow in the Zoom plugin's Authorization Patterns reference follow the initial token validity check. Step 2, Validate Required Scopes, asks whether the token has the scopes for the operation and returns a 403 with the required scopes if they are missing. Step 3, Check Resource Permissions, asks whether the user has access to the resource and whether the user is an admin, owner or member. Step 4, Execute Operation, calls the Zoom API and handles API-level authorization errors.